**Q: A colleague told me Anthropic teamed up with Mojang for the Agent Battle workshop, so it's an official Minecraft thing. Is that right?**

No. The README for Agent Battle, the "Claude plays Minecraft" workshop in Anthropic's `anthropics/cwc-workshops` repository, opens with a disclaimer that says the opposite: "Not an official Minecraft event." It goes on to state that Anthropic is not affiliated with, endorsed by, or sponsored by Microsoft / Mojang. Ownership is spelled out as well: the Minecraft trademarks, characters and game are the property of Microsoft / Mojang. Agent Battle is a demo from an Anthropic-run Code with Claude workshop that uses the game as the setting for learning Claude Managed Agents.